# `it only works with Opus 5.5, Sonnet 5.5 and later models`

`it only works with Opus 5.5, Sonnet 5.5 and later models` is a reason Claude Code shows when Code Mode, its experimental feature for making tool calls from JavaScript, can't run with the session's model. Start a new session with the full name of a supported model that your account can use:

```bash
claude --model claude-opus-5-5
```

On Microsoft Foundry, pass the name of your deployment of a supported model. Stay away from aliases such as `sonnet`, because they select older models on some providers.